An account executive at a logistics company keeps two windows open all morning: one with his deals and customer records, and one with Claude. He copies details from the first into the second and wonders whether there is a more direct way. He also wants to know which records Claude would be working from.

Salesforce in Claude, announced in beta on September 15, 2026, is meant for this. It is a plugin, an add-on for Claude, and it was built with Salesforce. It brings a seller's accounts, opportunities, and pipeline into Claude. That data arrives under the seller's existing Salesforce permissions, so the access the account executive already has in Salesforce is the access that applies when his records come into Claude.